After a rough week, the team behind a code-review bot on the Claude API finds two records of Anthropic employees looking at its messages, each with a different short explanation. The team lead needs a plain sentence for each in the retrospective.

These are `anthropic_access` events from Access Transparency, which records human views of covered content on the Compliance API Activity Feed. The explanation is the `reason_code` field, and two codes describe viewing:

| Code | Meaning |
| --- | --- |
| `safety_review` | Content was viewed as part of a usage-policy or safety investigation |
| `incident_response` | Content was viewed while investigating an incident affecting the customer's organization |

The lead can therefore write that the `incident_response` view belonged to the investigation of an incident affecting her organization, and that the `safety_review` view was part of a usage-policy or safety investigation. Neither record names the employee, because individual identity is not disclosed.